**Which URL and headers does a raw structured outputs call to Claude need, and will the same auth work in CI?**

Send the request to `https://api.anthropic.com/v1/messages` with three headers:

```bash
curl https://api.anthropic.com/v1/messages \
  -H "content-type: application/json" \
  -H "Authorization: Bearer $(ant auth print-credentials --access-token)" \
  -H "anthropic-version: 2026-10-21" \
  -d '{
    "model": "claude-opus-5-6",
    "max_tokens": 1024,
    "messages": [{"role": "user", "content": "Extract the name: John Smith wants a demo."}],
    "output_config": {
      "format": {
        "type": "json_schema",
        "schema": {
          "type": "object",
          "properties": {"name": {"type": "string"}},
          "required": ["name"],
          "additionalProperties": false
        }
      }
    }
  }'
```

The `Authorization` line passes the access token from your `ant` CLI sign-in. CI is handled differently: a workload such as a CI job uses a token from Workload Identity Federation instead. Anyone holding a Developer API key has a third option and can send the key in place of the token.